**Troubleshooting the Claude Dreams API: locating a dream and its result**

These entries cover dreams, the asynchronous jobs in the Claude API that reorganize a memory store, and the endpoint `GET /v1/dreams/{dream_id}`. The Dreams API is in research preview, and its request and response shapes may change without the deprecation period of stable endpoints.

**"My input memory store looks unchanged after the dream ran."**
That is the default behavior. A dream leaves the input store alone and writes its reorganized version to a new memory store. Fetch the dream and compare two arrays in the response. `inputs` and `outputs` hold entries such as `{"type": "memory_store", "memory_store_id": "..."}`, so the `memory_store_id` in `outputs` identifies the store to open. The response also reports `output_behavior`, which appears as `{"type": "create_new"}` in the example response.

**"I wanted the result in the original store."**
A dream writes into its input memory store when `output_behavior` is set to `update_existing`. Without that setting, expect a separate new store.

**"I am not sure which ID belongs in the URL."**
The `dream_id` path parameter is a string that takes the dream's own ID, which looks like `drm_...`. A `memory_store_id` or `session_id` from a response is a different identifier, so check for the `drm_` prefix.

**"The dream was archived. Can I still read it?"**
Yes. The Get a Dream endpoint returns archived dreams as well, through the same request.